Catching a dropped connection during a streamed Claude Messages API reply means importing the right library, and the choice depends on which version of the Anthropic Python SDK is installed. Versions before 1.0 rely on `httpx`. From version 1.0 onward, installing the SDK brings in `httpx2`, whose error appears in the `except` clause that follows a `try` block around the stream:

```python
except (anthropic.APIError, httpx2.TransportError) as error:
    print(f"\n[interrupted: {error}]")
```